Your logs show `refusal` on two idle events in the same Claude Managed Agents session, yet you believe only one turn was declined. Before treating this as two incidents, check whether the session uses async tools. With them, a later `session.status_idle` event can carry a refusal that an earlier one already reported. Any action triggered on refusal, such as posting a notice to the user, should therefore tolerate repeats in sessions with async tools.